**Q: Reviewers ask "where did that come from?" about every line Claude writes in a legal summary. Any Anthropic example on making output traceable?**

Look at the Citations recipe in the Claude Cookbook: https://platform.claude.com/cookbook/misc-using-citations. It offers guidance on how to ensure the accuracy and explainability of information, which is what your reviewers are after. The topic matters in legal summaries because proper attribution and citation support credibility, and Claude can be prompted to include citations for the legal points it references so that legal professionals can review and verify them more easily. For the summarizing itself, the Cookbook has a separate summarization recipe with a contract example at https://platform.claude.com/cookbook/capabilities-summarization-guide.